**What does it take to port a Python app from Claude on Vertex AI to Claude Models on Google Cloud (Anthropic managed)?**

Begin with the first-time setup, which involves a Marketplace subscription, two services to enable and an Anthropic organization. Grant `roles/claude.user` to the identity that makes calls. Next, swap `AnthropicVertex` for this platform's client, which is in beta and installs with `pip install -U "anthropic[google_cloud]"`, and set the project and workspace ID:

```python
from anthropic import AnthropicGoogleCloud

client = AnthropicGoogleCloud(project="my-project", workspace_id="wrkspc_...")
```

The variables `ANTHROPIC_GOOGLE_CLOUD_PROJECT` and `ANTHROPIC_GOOGLE_CLOUD_WORKSPACE_ID` can supply those values too. Finally, look for older model IDs that have an `@` before the date and change that `@` to a hyphen. If you use Vertex AI's regional or multi-region endpoints, check your data-location needs before starting, as the location here stays `global`.